# Which curl Request Retrieves a Claude Model on Your Platform?

The beta Get a Model endpoint ends in `/v1/models/$MODEL_ID` on each of three platforms, but the host and the authentication differ. Pick the request that matches where you reach Claude.

**If you call the Claude API directly,** use `api.anthropic.com` and pass your API key as a bearer token:

```bash
curl https://api.anthropic.com/v1/models/$MODEL_ID \
    -H 'anthropic-version: 2026-10-21' \
    -H "Authorization: Bearer $ANTHROPIC_API_KEY"
```

**If you use Claude Platform on AWS,** the host contains your AWS region. The request is signed through curl's `--aws-sigv4` option with AWS credentials, and it names a workspace in a header:

```bash
curl https://aws-external-anthropic.$AWS_REGION.api.aws/v1/models/$MODEL_ID \
    -H 'anthropic-version: 2026-10-21' \
    --aws-sigv4 "aws:amz:$AWS_REGION:aws-external-anthropic" \
    --user "$AWS_ACCESS_KEY_ID:$AWS_SECRET_ACCESS_KEY" \
    -H "x-amz-security-token: $AWS_SESSION_TOKEN" \
    -H "anthropic-workspace-id: $ANTHROPIC_AWS_WORKSPACE_ID"
```

**If you use Google Cloud (Anthropic managed),** the project and workspace go in the URL, and the bearer token comes from `gcloud`:

```bash
curl https://claude.googleapis.com/v1/projects/$ANTHROPIC_GOOGLE_CLOUD_PROJECT/locations/global/workspaces/$ANTHROPIC_GOOGLE_CLOUD_WORKSPACE_ID/invoke/v1/models/$MODEL_ID \
    -H 'anthropic-version: 2026-10-21' \
    -H "Authorization: Bearer $(gcloud auth application-default print-access-token)"
```

All three commands send `anthropic-version: 2026-10-21`. That header is one of three optional headers the endpoint accepts, along with `anthropic-workspace-id` (a string) and `anthropic-beta` (an array of AnthropicBeta values). Of the three commands, only the AWS one sends `anthropic-workspace-id`, and none sends `anthropic-beta`. The Google Cloud command identifies its workspace through the `workspaces/` segment of the path instead.